# Briefing: join failures and permission failures in a Zoom Video SDK Unity build

**Where the advice comes from.** "Unity Common Issues" is a troubleshooting guide in the Video SDK skill of the Zoom plugin, a partner-built Claude plugin in Anthropic's `knowledge-work-plugins` GitHub repository. The file is `partner-built/zoom-plugin/skills/video-sdk/unity/troubleshooting/common-issues.md`.

**What it covers.** The guide has four headings:

1. Missing API from native docs
2. Join/session event issues
3. Platform build permission problems
4. Rendering/state mismatch

This briefing takes the second and third.

**Join and session events.** When joining a session or receiving its events goes wrong, the guide names three things to check. The token must be valid. The order in which events are bound in the Unity wrapper, the layer through which a Unity project uses the SDK, must be verified. Finally, the developer should make sure that the Unity scene lifecycle does not drop active handlers, which are the pieces of code currently bound to those events.

**Permissions in a platform build.** For permission trouble, the guide points first to the build settings of the target platform, where microphone and camera permissions should be confirmed. It then calls for another round of testing on clean devices, so that the permission prompts appear fresh.

**How the two differ.** The event checks look at the token, the binding order and the life of the scene. The permission checks look at the build configuration for one platform and at the state of the device used for testing.